**`us-east5`: recommended, not required**

`us-east5` is where Anthropic reads and writes your Google Cloud Storage bucket from, which is why Anthropic recommends it for customer-owned storage in Enterprise Frontier Safeguards (beta). Any region in the **Google Cloud region** list of the Claude Console's **Connect storage** dialog is also allowed, though a bucket elsewhere can affect your network transfer costs. The region you pick decides where your cloud provider stores the bucket's objects. It has no effect on where model inference runs or where Anthropic processes your data.